**`anthropic-version` and `anthropic-beta` on Get Bundle Credential**

Get Bundle Credential, the beta Claude API endpoint that retrieves one credential of a Claude Tag Bundle, accepts two optional headers. `anthropic-version` is a string. `anthropic-beta` is an array of AnthropicBeta values. Anthropic's example curl request for this endpoint sets them as follows:

```bash
-H 'anthropic-version: 2026-10-21' \
-H 'anthropic-beta: experimental-claude-tag-2026-10-21'
```